# Briefing: Organization, API Key and Older Tunnel Endpoints in the Claude API

This briefing covers four entries under the `/v1/organizations` path of the Claude API.

**Identifying the organization.** Get Current Organization is `GET /v1/organizations/me`. It takes no organization ID in its path, and it retrieves information about the organization associated with the authenticated API key.

**Listing keys.** List API Keys is `GET /v1/organizations/api_keys`.

**Inspecting one key.** Adding a key's ID to that path gives Retrieve API Key (Admin API), `GET /v1/organizations/api_keys/{api_key_id}`. It looks up a single API key in the organization by ID and retrieves information about it. Three points apply to this endpoint:

- The caller must use an Admin API key.
- Its intended use is programmatic key management.
- The key's secret value is never returned.

People who want to view or create their own API keys go to the API keys page in the Claude Console.

**Older tunnel endpoints.** The Admin API endpoints at `/v1/organizations/tunnels` have been superseded by the Tunnels API at `/v1/tunnels`. They remain available during a migration window. Their replacement is in research preview, needs the `anthropic-beta: mcp-tunnels-2026-06-22` header, and may change without a deprecation period.